Setting a scope or an `aud_tenant` value (the authorization server tenant) on a `wag` vault credential in self-hosted Claude Managed Agents causes those values to travel with three IDs: one for the agent, one for the tenant and one for the workspace. The last two read `default` every time in the documented setup, and the identity presented is the agent's, never a user's. The object holding all of this is the workload authorization grant.